**Briefing: Anthropic's commerce agents blueprint (Sep 2, 2026)**

**What was announced.** Anthropic's Claude changelog for Sep 2, 2026 carried an entry titled "Build shopping and merchant agents from a working blueprint." It announced a blueprint for building commerce agents with Claude. The blueprint is a working reference, which means that developers can begin from something that already works instead of building from nothing. The entry was filed under the Engineering department and the API account type.

**The two agents.** Commerce agents in the blueprint come in two kinds, distinguished by the party that each one represents:

- The shopping agent acts for the customer.
- The merchant agent acts for the store.

**What comes with it.** A Claude Code plugin is included in the blueprint.

**Reported results.** In the same entry, Anthropic stated that retailers running shopping agents on Claude had seen carts up to 35% larger and shoppers 60% more likely to complete a purchase. These figures are Anthropic's claim, and they concern shopping agents, the kind that acts for the customer. The cart figure carries the qualifier "up to," so 35% is the largest increase being described and should not be quoted as a typical one.